Dev sells a paid newsletter and collects card payments from readers. The amount that reached his bank this month looks smaller than what readers paid, and he wants to see where the difference went. He also has a reader to enroll by hand.

For Stripe accounts, the Windsor.ai for Finance plugin for Claude has a dedicated skill named `stripe`. It analyzes Stripe payments and subscriptions through Windsor.ai, and it creates customers and subscriptions. It is meant for questions about Stripe charges, revenue, refunds, fees, payouts, balance and invoices.

To look into the gap, Dev can ask Claude about his charges, refunds, fees and payouts, all of which the skill lists. Enrolling the reader falls under the same skill, because creating a customer and a subscription is its other stated job.